**Q: I'm new to this space. Who is Mark Gilbert, and what did he say about Zocks working with Claude?**

Mark Gilbert is the CEO and Co-founder of Zocks, an AI meeting assistant for financial advisors. In Anthropic's Claude for Financial Advisors announcement, he said that the expanded collaboration between Claude and Zocks brings together data and personal client context that used to be fragmented across sources and systems. He added that it gives enterprise firms greater flexibility to build AI workflows around how their advisors actually work. Gilbert's premise was that "Good financial advice depends on knowing what's going on in a client's life, not just what's in their accounts," and he said every task and analysis through Claude is now grounded in a more complete understanding of the client.